`WithRawResponse` on `client.Beta.Sessions.Events` is where a reconnect begins for a Claude Managed Agents session (beta) in the C# SDK. Plain `StreamStreaming` doesn't connect until you start reading it, so the raw-response form is the one to open first. The session status comes second and the event history third:

```csharp
var events = client.Beta.Sessions.Events;
using var stream = await events.WithRawResponse.StreamStreaming(session.ID);
var status = (await client.Beta.Sessions.Retrieve(session.ID)).Status;
var history = (await events.List(session.ID)).Paginate();
```

A stream delivers only events that occur after it opens, so earlier ones have to come from the history.